Timing is one common reason that a device with a profile or local configuration displays the standard claude.ai sign-in screen in Claude Desktop on third-party (3P). If the app was already open at the moment the configuration was applied, it may not have read those settings, and the home screen doesn't appear. The remedy for this cause is to fully quit the app and relaunch it.